Only one component of self-hosted Claude Managed Agents needs the inference credential, and that is the server (`cma-server`). The server runs the agent loop and calls your inference provider whenever the agent needs the model, and this credential authenticates those model calls. Your applications do not need it, and neither do the workers that run shell and file tools in your sandboxes. Applications use the server API key, while workers that poll the server use an environment key.